# Troubleshooting: a Claude Code hook misses some file changes

**Symptom.** A `PostToolUse` hook (a shell command that Claude Code runs after a tool call succeeds) handles most of the files Claude changes, but some changed files never reach it. The settings look like this:

```json
{"hooks": {"PostToolUse": [{"matcher": "Edit|Write", "hooks": [{"type": "command", "command": "prettier --write ..."}]}]}}
```

**Cause.** A matcher limits which occurrences of an event trigger the hook; with no matcher, the hook would fire on all of them. Here `"Edit|Write"` admits only the `Edit` and `Write` tools and excludes `Bash`, `Read` and the rest. Claude can also create or modify files by running shell commands, and those changes do not go through `Edit` or `Write`.

**Fix, when once per turn is enough.** Add a `Stop` hook that scans the working tree. This suits hooks that must see every file change, such as compliance scanning or audit logging.

**Fix, when you need coverage on each call.** Extend the matcher so that it also matches `Bash|PowerShell`, and have the script list modified and untracked files with:

```bash
git status --porcelain
```

Include both shell tools, because matching `Bash` alone is not enough.

**Fix, when only particular files matter.** Use a `FileChanged` hook, which runs when a specific file changes on disk, whatever wrote it. Its matcher is a list of literal filenames to watch rather than tool names, for example `.envrc|.env`.